**Questions C# developers ask in their first week with Claude Managed Agents**

*Where are the Managed Agents methods on the client?*
They hang off `client.Beta`, because Managed Agents is a beta feature in the Anthropic C# SDK. Agents are handled by `client.Beta.Agents`, the environments they run in by `client.Beta.Environments`, and individual runs by `client.Beta.Sessions`.

*Do I have to attach a beta header to these calls?*
No. Each method under `client.Beta` adds its beta header itself, so calling code passes only the request parameters.

*Which `using` directive do I need for a given type?*
Match the namespace to the resource. Types for `client.Beta.Vaults` are in `Anthropic.Models.Beta.Vaults`, and the pattern carries over:

```csharp
using Anthropic.Models.Beta.Agents;        // client.Beta.Agents
using Anthropic.Models.Beta.Environments;  // client.Beta.Environments
using Anthropic.Models.Beta.Sessions;      // client.Beta.Sessions
```

When a type name is unfamiliar, look it up in the SDK repository instead of guessing at it.

*Should my C# program create the agent?*
Preferably not. The recommended practice is to describe agents and environments in files kept under version control and to sync those files with the `ant apply` command of the Anthropic CLI. The application then works with resources that already exist.

*How do I see what a session did?*
Open its trace page. Given a `session` object returned by `client.Beta.Sessions.Create`, this line prints the address:

```csharp
Console.WriteLine($"Trace: https://platform.claude.com/workspaces/default/agents/sessions/{session.ID}");
```

The `default` segment is right only when the API key belongs to the Default workspace. For a key in any other workspace, put that workspace's ID in its place.